Three worker machines host the pods of a garden-layout agent, and a test ping from one pod to another got an answer. In self-hosted Claude Managed Agents on Kubernetes, an answer means that pings bypass network policies, so code in a sandbox pod can send data to any address in any `egress.mode`. The fix is made on the nodes, with one rule for IPv4 and one for IPv6:

```bash
iptables -w -t mangle -I PREROUTING 1 -i veth+ -p icmp --icmp-type echo-request -j DROP
ip6tables -w -t mangle -I PREROUTING 1 -i veth+ -p ipv6-icmp --icmpv6-type echo-request -j DROP
```

Run both on each sandbox node, all three here, and have every node run them at each boot. Replace `veth` with the pods' interface prefix from `ip link`; if the interfaces have a `master`, write its name in place of `veth+`. Ping again and confirm `100% packet loss`.